**Managed Agents security settings and the objects that hold them**

Each security setting in Claude Managed Agents (beta) belongs to a particular object:

- `networking.type` is set on the environment.
- `injection_location` and `networking` are set on each environment variable credential in a vault.
- `allowed_domains` is set on each web tool.
- `permission_policy` is set on each tool.
- `default_config.enabled` is set on the agent toolset.
- `budget` is set on each session and deployment.

Amazon Bedrock lacks some of these settings or gives them other defaults.